Amara, a graduate student in systems security, opens a blank Jupyter notebook to build a bug-finding agent and doesn't know what to install or import first. The Claude Cookbook vulnerability detection notebook (April 2026) starts by installing the Python Claude Agent SDK together with `python-dotenv`:

```bash
pip install -U claude-agent-sdk python-dotenv
```

The package is installed as `claude-agent-sdk` with hyphens and imported as `claude_agent_sdk` with underscores. The notebook imports eight names from it:

```python
from dotenv import load_dotenv
from claude_agent_sdk import (
    AssistantMessage,
    ClaudeAgentOptions,
    ClaudeSDKClient,
    Message,
    ResultMessage,
    TextBlock,
    ToolUseBlock,
    query,
)

load_dotenv()
MODEL_NAME = "claude-opus-4-7"
```

`query` and `ClaudeSDKClient` run the agents, `ClaudeAgentOptions` configures them, and the message and block types let Amara inspect the stream that comes back. Inside a notebook cell, she writes the install command as `%pip install -U claude-agent-sdk python-dotenv`.